# With and without the Knowledge Graph: Step 2 of k12-lesson-differentiation

Anthropic's `k12-lesson-differentiation` skill (GitHub repository anthropics/k12-teacher-skills) turns an existing K-12 lesson into three proficiency tiers. Its second step, "Ground in standards", has two paths, depending on whether the Learning Commons Knowledge Graph (KG) connector is present in the conversation.

| | KG connected | KG not connected |
|---|---|---|
| Basis for grounding | The subject's instructions in `references/learning-commons-kg.md` | Claude's best knowledge |
| Requirement | Call the KG before drafting | Add a footer to the teacher plan |
| Warning | Not calling is a critical failure, however the lesson was obtained | Do not invent KG citations |

The footer for the unconnected path reads: "Generated without the Learning Commons KG. Standard text, prerequisite grounding, and misconceptions reflect general best practice."

One case shows why finding a lesson and grounding it are kept apart. In math or science only, a teacher may name a curriculum lesson by position or title, for instance "IM Grade 6, Unit 2, Lesson 3" (IM is Illustrative Mathematics) or "the OpenSciEd lesson on ecosystem dynamics". The skill calls this Scenario B3. Claude is not to request an upload or a link; it moves directly to Step 2, where the `find_curriculum_lessons` tool retrieves the materials. That retrieval does not count as the grounding that Step 2 demands.

A teacher's request for a quick draft does not shorten the step either. The skill builds the draft on Steps 2–3, so every KG call and the Step 3 differentiation rules come before any sketch, and an ungrounded draft is also a critical failure. The draft exists only as chat text. The documents follow at Step 5, in the turn when the teacher gives the go-ahead.